**Architecture briefing: Claude inside Sett's ad pipeline**

*Subject.* Sett builds AI-powered playable ads, the interactive mini-games that mobile game studios use to acquire users. Anthropic's case study lists Sett as a small software company in the EMEA region that uses the Claude Platform, with AWS as its partner.

*Core model.* Opus 4.5 sat at the center of Sett's architecture as described in the case study. It handled two jobs that produce a playable ad: planning and creative coding.

*Orchestration.* Claude also works as the orchestrator agent, meaning the component that manages the whole production workflow. It delegates specific tasks to other specialized diffusion models and treats them as tools for reaching the best possible result, while Claude keeps charge of the overall process.

*Measurement.* During implementation, Sett put significant effort into evaluation systems. The team split the complex creative task into component sub-evaluations so that performance could be measured at each stage of production.

*Operational support.* Teams at Anthropic and at Amazon Bedrock supported Sett on operational aspects and helped resolve scaling challenges efficiently. The case study notes that implementation moved quickly once Sett had decided to build on Claude.

*Commitment.* Yoni Blumenfeld, CTO and Co-Founder at Sett, tied the design to the company's experience with the model: "The trust we've built in Claude's capabilities and consistency has led Sett to make foundational architectural decisions based on its technology." He added, "We believe that Claude is the way to win."